**Q: I heard developer satisfaction went from 3.8 to 4.6 across all Mintlify customers once the Claude assistant launched. Accurate?**

The numbers are right, but the scope is not. Anthropic's Mintlify case study reported that rise, from 3.8 to 4.6 out of 5, at one enterprise customer after it implemented Mintlify's Claude-based documentation assistant. Developers there particularly valued getting instant answers during off-hours.

Two other customer results in the case study are broader. Mintlify customers reported saving 8-12 hours per week on documentation maintenance. For customers with thousands of API developers, the case study said the AI assistant translated to hundreds of support hours saved monthly.